**Q: Claude just drafted an Agent Skill for me. What should I clean up before testing it?**

Make two passes. The first is for conciseness: check whether the draft contains unnecessary explanations, and ask Claude to cut them. For example:

```text
Remove the explanation about what win rate means - Claude already knows that.
```

The second pass is for information architecture, meaning how the content is organized. Ask Claude to arrange it more effectively, such as by moving material that may grow into its own file:

```text
Organize this so the table schema is in a separate reference file. We might add more tables later.
```

Both requests go to the Claude instance that wrote the draft.